Allianz is a large insurance company in the EMEA region that uses Claude Platform. It said of its partnership with Anthropic: "With this partnership, Allianz is taking a decisive step to address critical AI challenges in insurance. Anthropic's focus on safety and transparency complements our strong dedication to customer excellence and stakeholder trust." Anthropic's enterprise page reported 90% week-over-week growth in the company-wide deployment, with rapid global adoption.